**Q: What does `--drain-marker-file` do on a self-hosted runner? Will it change how the runner shuts down?**

It only changes what gets reported. Claude Code 2.1.271, released September 14, 2026, added this option:

```
claude self-hosted-runner --drain-marker-file <path>
```

When the runner drained after a SIGTERM signal and the file at `<path>` existed at that moment, the runner reported its exit to the server as a host drain. The effect was telemetry only, so the flag labels the exit on the server's side and should not be treated as a control over the drain itself. The host-drain report depended on the marker file being present when the SIGTERM drain took place.